# Note to a new teammate: "Foundry" means two different things

Welcome aboard. Your first ticket involves mid-conversation system messages on Microsoft Foundry, so here is what to know. The feature lets us append a message with `role` `"system"` to the `messages` array in the Claude Messages API. The new instruction carries system authority, and the cached prefix ahead of it stays valid.

Microsoft Foundry comes in two hosting options, and they do not list the same models for this feature. Always ask which one a ticket means.

Microsoft Foundry (hosted on Anthropic) has the long list: Claude Fable and Claude Mythos, each in versions 5.2, 5.1 and 5; Claude Opus 5.6, 5.5, 5 and 4.8; Claude Sonnet 5.6 and 5.5; and Claude Haiku 5.5. That support is for the Messages API. Managed Agents, where the equivalent is a `system.message` event, is not listed for this option.

Microsoft Foundry (hosted on Azure) has six models, again through the Messages API. Three are Opus models (Claude Opus 5.5, 5 and 4.8), and the others are Claude Sonnet 5.6, Claude Sonnet 5.5 and Claude Haiku 5.5.

Going from Anthropic hosting to Azure hosting therefore removes seven choices. All three Fable versions go (5.2, 5.1, 5), all three Mythos versions go (5.2, 5.1, 5), and so does Claude Opus 5.6. People tend to miss that last one because the other Opus models carry over.

The Sonnet and Haiku entries are easy to remember. Both Foundry options list exactly Claude Sonnet 5.6, Claude Sonnet 5.5 and Claude Haiku 5.5, with no other model from those families. You will find the same three on Claude Platform on AWS, on Claude Models on Google Cloud (Google managed), and on Amazon Bedrock (bedrock-runtime), where only InvokeModel applies.